**How much access should we give Claude Tag on day one?**

*We're connecting tools for our Slack rollout, and I'm torn between giving it everything and giving it almost nothing.*

Grant read broadly and write narrowly. Read-only connections across the tools your teams work in are a sound day-one default for Claude Tag. Add write access per team's access bundle, and only where you want Claude Tag changing things. Revisit those grants as it earns trust.

The reason to settle this at connection time is that Claude Tag uses its own service accounts for a channel's shared work, not the access of whoever asked. Everyone in the channel gets the same capability from its connections, so least privilege is a choice you make as you connect each tool.